**Deliberate failures in the MCP Inspector**

The MCP Inspector shows the error message Claude would get from an MCP server when a tool call fails, so developers should make each tool fail on purpose and read it. In some failures the message itself states the cause. Sending `tomorrow` as a `day` input that expects a date produces an error naming `day` and saying it should be a valid date. Booking room 7, which doesn't exist, produces the message the developers wrote for `book_room`: "No room has the ID 7".